**A connected Claude connector whose tool call fails**

An MCP server can pass connection and sign-in as a Claude connector and still fail later, during a conversation. In that case the request from Claude arrived at the server, and the server answered the tool call with an error result. Searching for an `ofid_` reference ID won't turn one up, because the connection itself didn't fail. On claude.ai and in the desktop app, Claude reports this situation as "Unexpected error while invoking tool", with the name of the tool after it.